A user of Anthropic's Engineering plugin (repository anthropics/knowledge-work-plugins) who wants a change reviewed supplies a pull request URL, a diff or a file path, as the argument hint "<PR URL, diff, or file path>" indicates. Leaving out any specific file or URL leads to a question: Claude is told to ask what should be reviewed. The skill behind this behavior is code-review, invoked like so:

```
/code-review <PR URL or file path>
```